A contributor who alters how Anthropic's official C# SDK behaves is asked for a specific kind of evidence: one test that fails on the old code and passes on the new code. Someone who adds an internal class is asked to unit-test that class directly rather than rely only on end-to-end tests. Both expectations are written in `CLAUDE.md`, the guide for human and AI contributors to the `anthropic-sdk-csharp` repository.